Production use is the case Anthropic cautions about for apps that let users sign in with Claude: the software is prerelease and might not be suitable for it. A parameter, an endpoint or a behavior that an app depends on can change before the beta ends. The terms that govern the feature are the Service Specific Terms plus the organization's own agreement with Anthropic, such as the Commercial Terms of Service. Anthropic's name for this kind of offering is a Beta Service.